**Why the MCP Inspector may not use your webhook address**

If the MCP Inspector's Events webhook receiver is not using the public address you exported, there are three possible causes. The value may have been rejected: anything with credentials, a query string or a fragment, or anything other than an absolute `http(s)` URL, in `MCP_WEBHOOK_PUBLIC_ADDRESS` produces a warning and is ignored. The web client may have been launched with `--webhook-public-address`, which takes priority over the environment variable. Or the address may have been edited under **Client Settings → Webhook receiver**, a change that lasts as long as the process runs.